**Side-by-side scenarios in Claude beyond budgets**

Asking Claude in chat to show scenarios "side by side" is not limited to budgets. The same approach works on any multi-scenario question, meaning one in which several possible futures are weighed against each other. Staffing plans and program expansion are two examples. As with a budget, the comparison view is there to show which of the futures hurts.